The "Close my account" button on a knitting-pattern marketplace only flips a flag to inactive. The seller's name and email address, received when she registered with her Claude account, stay in the database indefinitely.

Those details are Sign-In Data, and a developer who offers Sign in with Claude, a beta service, has a deletion duty for them under Section 2 of Anthropic's Linked Identity Terms. The marketplace must delete Sign-In Data, such as name and email address, within 30 days after the user's account with the marketplace closes or at the user's request. There is one exception: the developer can keep the data when law requires keeping it.

The fix is to make account closure, and any deletion request from a user, lead to real removal of that data. An inactive flag alone leaves the name and address in place.